# Claude Tag and the life of a bug report

Claude Tag lets an engineering team hand bug work to Claude from inside Slack. It can carry a report all the way to a draft pull request, a pull request being a proposed code change opened for review. The work it covers includes reproducing the issue, keeping watch over a channel where bugs are reported, digging for a root cause, and following a pull request's CI until it turns green.

Every request starts as an ordinary Slack message addressed to `@Claude`, pasted into the channel or thread where the bug is being discussed. Claude does the work in an isolated workspace, and the thread receives both the progress updates and the final result. The form of that result follows from the prompt. One prompt produces a draft pull request, another a written account of the root cause, and another a standing watch that triages new reports as they come in.

On GitHub, Claude acts under an identity of its own, the Claude GitHub App, which is the author of anything Claude opens there. A pull request from Claude Tag enters the team's review queue the same way any other pull request does, and it carries a link back to the Slack thread that it came from.

One prerequisite applies to all of this. The Slack channel must have a code connection, such as GitHub. That connection is required because Claude uses it to read the repository and to open draft pull requests.